Email, call scripts and LinkedIn messages each get their own drafting rules when Claude writes sales outreach from Common Room data. Those rules cover how a message is built and how long it may run. They are collected in an outreach formats guide that ships with the compose-outreach skill of the Common Room plugin. That plugin is partner-built and is found under `partner-built/common-room` in the anthropics/knowledge-work-plugins repository on GitHub.